**Raising the output limit to 25,000 breaks a Python script**

A Python script that calls Claude without streaming works at a limit of 20,000 tokens and then fails after this change:

```json
{"max_tokens": 25000}
```

The new value crosses 21,333, the point at which the Claude Python SDK refuses a non-streaming request with a `ValueError`. TypeScript code would see `AnthropicError`, and Ruby code `ArgumentError`. The Claude API itself imposes no such threshold, so streaming the request avoids the refusal.